While documenting a wedding-planning assistant, a developer maps each admin button to the access it needs. Next to "forget this one note about the florist" she writes the permission whose name ends in `delete`.

That mapping is wrong for Claude Models on Google Cloud (Anthropic managed). A note is a memory inside a memory store, and removing one counts as changing the store, so the check is `memoryStores.update`:

```
DELETE /v1/memory_stores/{memory_store_id}/memories/{memory_id}
```

The same IAM permission covers updating the store, creating or changing a memory, and redacting a version from a memory's history:

```
POST /v1/memory_stores/{memory_store_id}/memory_versions/{memory_version_id}/redact
```

`memoryStores.delete` applies to a larger action, removing the entire store with `DELETE /v1/memory_stores/{memory_store_id}`. Both permissions come with `roles/claude.user` and `roles/claude.admin`. A caller with only `roles/claude.viewer` holds neither, and Google Cloud answers its request with HTTP 403.